**The response contract for a `customUrl` search server**

`customUrl` is the address of the search server that the built-in `websearch` server of Claude Desktop on third-party (3P) calls when `provider` is `custom`. That server has 15 seconds to reply with a 2xx status and a JSON body in this shape:

```json
{"results": [{"title": "...", "url": "...", "snippet": "..."}]}
```

Claude Desktop discards any result that has no `url`, uses no more than 10 results, and cuts each `snippet` to 1,000 characters. Versions earlier than Claude Desktop 20.10192.0 cut each `snippet` to 600 characters instead.